Lena leads a small backend team and once found an API key pasted into a config file. She wants her team's Claude Code plugin to look for leaked credentials at the moment before a file is written or edited.

The advanced example in the plugin-structure skill (plugin-dev plugin, in Anthropic's claude-plugins-official repository) does this in its made-up `enterprise-devops` plugin. In `hooks/hooks.json`, a `PreToolUse` entry, which applies before a tool is used, has the matcher `"Write|Edit"` so that it covers both file tools. Its hook is a command hook that runs `hooks/scripts/security/scan-secrets.sh` with `"timeout": 30`:

```json
"PreToolUse": [
  {
    "matcher": "Write|Edit",
    "hooks": [
      {
        "type": "command",
        "command": "bash ${CLAUDE_PLUGIN_ROOT}/hooks/scripts/security/scan-secrets.sh",
        "timeout": 30
      }
    ]
  }
]
```

The example lists this among its security hooks as "Secret scanning before writes".